**Our auth service swaps a Claude Code session token for internal credentials. Can we just give the session the same permissions as the engineer who started it?**

Keep the permissions narrower than that. Credentials derived from `CLAUDE_CODE_SESSION_ACCESS_TOKEN` should cover what a single coding session ought to be able to do, not everything the session's creator can do.

The reason is where the token lives. In a Claude Code self-hosted environment (public beta on Team and Enterprise plans), it's an environment variable inside the session. Any code Claude runs, along with any tool or MCP server the session starts, can read and present it, and a valid token doesn't tell you which of those processes is calling. Whatever access you attach to the token is within reach of all of them.